# Design note: naming conventions for our PHP batch wrapper

Our wrapper submits Message Batches, groups of Claude API message requests, through the Claude API PHP SDK. This note records how it spells the request identifier and how it will handle the beta interface.

**Decision: write `customID` everywhere.** Each batch request carries an identifier that we assign. The SDK lets the request key be `customID` or `custom_id`, and both are correct. We chose `customID` because result entries use that same name for their property, so the code reads identically on the way out and the way back.

**Rejected: `customId`.** It looks like ordinary camelCase, but the SDK transmits it unaltered, leaving the request without a `custom_id`. To keep that spelling out, one helper builds every entry:

```php
function batchEntry(string $id, array $params): array
{
    return ['customID' => $id, 'params' => $params];
}
```

**Lookup by identifier.** We cannot count on results following submission order. The wrapper indexes them by identifier so that callers can find the entry for a given request:

```php
$byId = [];
foreach ($client->messages->batches->resultsStream($batch->id) as $entry) {
    $byId[$entry->customID] = $entry;
}
```

**Beta support.** `$client->beta->messages->batches` mirrors the names of the standard interface, so the helper and the lookup logic can be shared. The difference to account for is `betas:`, an argument that the beta interface takes in two places, `create()` and `resultsStream()`. A beta mode in the wrapper should be able to pass it to both calls.